**Code scanning alerts that close after a later scan**

A GitHub code scanning alert may close simply because a subsequent scan failed to report the same finding. That matters when a scan has a gap. So, following some scans whose own records reveal one, no report reaches the workflow steps that locate the SARIF file and upload it with `github/codeql-action/upload-sarif@v4`. This is how the Claude Security plugin's GitHub Action behaves, and the explanation for a given run appears in the job's log.